**Meta-summarization on a document that already fits**

Meta-summarization (summarizing chunks separately, then combining the chunk summaries) is not reserved for oversized input. Anthropic's legal summarization example applies it to a sample sublease agreement PDF that fits entirely within Claude's context window, so the technique isn't strictly necessary there. It can still pay off, because the final summary often captures important details that a single-summary approach missed. The method becomes essential once a document exceeds the context window, or when multiple related documents are summarized together.